**Q: My Claude batch has ended. I was going to zip the results with my original input list, since they come back in the order I sent them, right?**

Don't count on that order. In the Claude Cookbook's cost optimization example, ten claims submitted as CLM-001 through CLM-010 came back starting with CLM-005, CLM-009 and CLM-001. Match each result to its request with `res.custom_id`, the identifier you set at submission.

With the Anthropic Python SDK, iterate over `client.messages.batches.results(batch.id)`, confirm that `res.result.type == "succeeded"` before using a result, and read the response from `res.result.message`:

```python
messages_by_id = {}
for res in client.messages.batches.results(batch.id):
    if res.result.type == "succeeded":
        messages_by_id[res.custom_id] = res.result.message
        print(res.custom_id, res.result.message.usage)
```

Here `batch` is the object that `client.messages.batches.create` returned, and `usage` holds that response's token counts.